**`UpdateAccountTelemetryDestination` handles All except lists**

`UpdateAccountTelemetryDestination` is the IAM action to use when a telemetry destination on Claude Platform on AWS has an **All except** list that needs changing. The per-workspace actions, `AddTelemetryDestinationWorkspace` and `RemoveTelemetryDestinationWorkspace`, do not serve that case, as they apply only where the destination's **Workspaces** option is **Selected**. The Update action is account-scoped, needs `Resource: "*"`, and should go only to principals trusted with all of the organization's telemetry.